**What does `/claude-api cost-optimize` actually do?**

*I saw the command mentioned. Is it just a model picker?*

It is much broader than that. `/claude-api cost-optimize` is the holistic cost workflow for a project that calls the Claude API. You invoke it as:

```
/claude-api cost-optimize
```

The pass covers request shape, caching, loop structure, output, batching, effort and model, so model selection is one of seven areas. Its opening step establishes three things: the scope, the quality bar and the baseline. Its last step produces two deliverables, the cost profile and the changes. The order of its steps is deliberate, with quality-neutral savings such as caching handled before levers like effort and model.